The Code of Conduct in Anthropic's anthropics/claude-code-action repository makes community leaders responsible for clarifying and enforcing its standards and for taking appropriate and fair corrective action against behavior they deem inappropriate, threatening, offensive or harmful. Leaders have both the right and the responsibility to remove, edit or reject comments, commits, code, wiki edits, issues and other contributions that are not aligned with the code. They will communicate the reasons for moderation decisions when appropriate.